**Q: I always figured the single `await` on `with_raw_response.create(...)` fetched everything, and that parsing afterwards was a normal call. Does that still hold for `AsyncAnthropic` in Python SDK 1.x?**

That held in 0.x of the `anthropic` Python SDK, and 1.x breaks it. On `AsyncAnthropic` and the other `Async*` platform clients, `.with_raw_response` now returns an `AsyncAPIResponse`, and its body-reading methods are coroutines. The four methods are `parse()`, `json()`, `text()` and `read()`, and each one needs its own `await`:

```python
raw = await client.messages.with_raw_response.create(...)

# 0.x
message = raw.parse()

# 1.x
message = await raw.parse()
```

On the sync client, `raw.parse()` stays an ordinary call with no `await`.